**I'm new to the Claude API. Do I have to tell Claude which language to answer in, or will it work that out?**

Claude does infer the response language from the conversation, so it works without an instruction. For a production application, you should still state the target language explicitly.

The most reliable place for that instruction is the system prompt, the set of instructions you pass in the `system` parameter of a Messages API request, apart from the user's messages. Placing it there keeps the instruction stable across every turn of the conversation. A line such as "Always respond in French, regardless of the language the user writes in." is the kind of wording to use.